**Q: Sentry API: what can I read at the organization level?**

The `sentry-api` skill reference in Anthropic's claude-tag-plugins repository lists six organization endpoints, all GET, where `{org}` is the organization slug:

```
GET /api/0/organizations/
GET /api/0/organizations/{org}/
GET /api/0/organizations/{org}/projects/
GET /api/0/organizations/{org}/repos/
GET /api/0/organizations/{org}/environments/
GET /api/0/organizations/{org}/tags/{key}/values/
```

The first returns the organizations that the token can see, and the second returns one organization's details. The `projects/` path lists the projects in the organization and takes `cursor` and `query` parameters. The `repos/` path lists linked source repositories, which serve commit and release linking. The `environments/` path shows the environments seen across the organization. Finally, `tags/{key}/values/` returns the distinct values of one tag key org-wide.